**Q: We deploy our Claude Enterprise MCP tunnel with Argo CD, under a custom install name. The certificate renewal steps seem written for Helm or Docker Compose. Which ones apply to us?**

Follow the Helm instructions wherever Argo CD has none of its own. The same rule covers installs made with `kubectl apply`, including Kustomize.

Unless a step says otherwise, the Helm renewal commands use `values.yaml` and the name `mcp-tunnel`. An install with another install name uses its own name in place of `mcp-tunnel` in each of its steps and commands, including those on linked pages. For example, a command that begins `kubectl -n mcp-tunnel` takes your install's name after `-n`.